Straight copies of a release and images built for a forward proxy call for different Helm values when the MCP tunnel stack in Claude Enterprise runs from your own registry. With straight copies, you want the chart's digests to take effect, and setting `repository` alone achieves that. With images that you built for a forward proxy, add `digest` alongside `repository`. These settings go under `gateway.image` and `tunnel.client.image`, while the Secret used for pulling is listed under `imagePullSecrets`.